Cost ratios between Claude model × effort cells (each cell is one model at one effort setting) are more robust than absolute cost figures, provided both cells were measured on the same billing basis. The billing basis is the accounting used, such as an eval harness's own ledger or Claude API billing. Absolute costs can shift materially between accountings, because these may count cache reads and writes differently.